Hand-built HTTP requests to Claude's Files API normally go out without any beta header, since that API is out of beta. Adding a `scope_id` filter changes this, because the request then lists files for a session in Claude Managed Agents, which is in beta. Such a request has to include `anthropic-beta: managed-agents-2026-04-01`. The SDK equivalent is passing `betas: ["managed-agents-2026-04-01"]` to `client.beta.files.list`.